**Q: I'm building a "Reset to default" button for a Slack channel's Claude Tag participation setting. What should it send?**

Have it store the `automatic` mode explicitly. In Update Slack Channel, the `settings` object looks like this in JSON:

```json
{"settings": {"reply_mode": {"type": "automatic"}}}
```

Don't wire the button to `null`. The Claude Tag API (beta, Claude Enterprise organizations only) doesn't let you clear `reply_mode`, so `null` sent to a channel that stores a mode returns `400`. It's accepted, with no change, only by a workspace or by a channel that stores no mode. Under `automatic`, labelled **Respond automatically** in claude.ai, Claude reads the channel and replies when it can help, though it can stop reading a quiet or busy channel on its own.